**Why recent linked billing requests may be missing from API results**

A customer's requests from the last hour or two may not yet show up when a platform pulls per-customer usage or cost figures. Four hours is the typical window for the numbers to update, and 24 hours is the upper bound. Reports that a platform builds on its linked customers should allow for that lag. These timings apply to the Usage and Cost Analytics API, the beta API for monitoring customers who link their Claude Console organization through Anthropic's linked billing beta.